A long conversation that comes back without any summary can point to a token limit that is too low. Anthropic saw this often when `max_tokens` was 4,096 and the model was Claude Opus 5.6. The tests covered compaction, which is in beta, and they also showed that this model's summaries ran longer than those from Claude Opus 5.5.